Remote services, and servers that must handle multiple clients, are best served over Streamable HTTP, while a local tool started as a subprocess by its host application fits the stdio transport. That division of the two Model Context Protocol (MCP) transports is the advice given in the guide to v2 of the MCP TypeScript SDK within the mcp-builder skill, published in the anthropics/skills GitHub repository.